**Discovering and fetching server prompts over MCP**

A client application connected to a Model Context Protocol (MCP) server may need to find out which prompts the server offers, and then fetch one of them with concrete values in place of its variables, such as a document ID. Both needs are met by adding prompt functionality to the MCP client. Listing returns all of the server's available prompts, while retrieval returns the messages of a single named prompt after the supplied values have been interpolated.